Agent identity, the model in which Claude holds its own admin-provisioned accounts in Claude Tag, ensures, according to Anthropic, that Claude's access to tools is "broad enough to be useful, but scoped enough to be secure at enterprise scale." Anthropic ties this to a larger change: the move from single-player AI, where one person chats with one assistant, to multiplayer AI, where Claude shares a channel with many people. It says that shift, in products like Claude Tag, makes long-running, team-based work possible.